The length rule for a `SKILL.md` body, the main text of a plugin skill, is to keep it under 3,000 words, with 1,500-2,000 words as the ideal. Detailed content is moved out of the body into the skill's `references/` directory. Anthropic states this among the writing style rules in the component schemas reference of the create-cowork-plugin skill, in the GitHub repository anthropics/knowledge-work-plugins.